`tools.custom.input_schema` is a read-only attribute of the `anthropic_beta_bedrock_agent` data source, which the Anthropic Terraform provider uses to represent a Managed Agents agent on Amazon Bedrock. It holds the JSON Schema for a custom tool's input parameters. Its type is String, the same type as the neighboring `name` and `description` attributes of `tools.custom`. The provider is public beta software and may introduce breaking changes.

```text
tools.custom
  input_schema  (String)  JSON Schema for custom tool input parameters.
```